The technical co-founder of an eight-person startup keeps pasting Claude Code configuration into the team chat and asking everyone to copy it. She wants one shared configuration, one bill, and a plan she can buy herself without a sales call.

Claude for Teams fits. It is a self-service plan, best for smaller teams, and it includes:

- collaboration features
- admin tools
- SSO (single sign-on)
- billing management
- server-managed settings, which provide organization-wide Claude Code configuration

Server-managed settings replace her copy-and-paste routine. To start, she subscribes to Claude for Teams at claude.com/pricing and invites her colleagues from the admin dashboard, and they install Claude Code and log in with their claude.ai accounts. Domain capture, role-based permissions, and the compliance API are what Claude for Enterprise adds, and that plan is best for larger organizations.